**Design note: routing queries to document agents with `IndexNode`**

*Goal.* Ravi Theja's Claude Cookbook recipe "Multi-document agents" (published March 2, 2024) builds retrieval-augmented generation over a large document collection with LlamaIndex and Claude, in Python. Under the DocumentAgents concept, each document is served by its own ReAct agent, an agent that reasons, calls a tool and reads the result. A retriever above them must pick the agent for each query.

*Agents.* Each one is created with `ReActAgent.from_tools(query_engine_tools, llm=llm, verbose=True)`, where `ReActAgent` comes from `llama_index.core.agent`, `query_engine_tools` is that document's list of tools and `llm` is Claude Opus 5.5. The agents live in a dictionary, `agents`, whose keys are the document titles listed in `wiki_titles`.

*Link between layers.* An `IndexNode` pairs a piece of descriptive text with an object, here the agent.

```python
from llama_index.core import VectorStoreIndex
from llama_index.core.schema import IndexNode

objects = []
for wiki_title in wiki_titles:
    wiki_summary = (
        f"This content contains Wikipedia articles about {wiki_title}. Use"
        " this index if you need to lookup specific facts about"
        f" {wiki_title}.\nDo not use this index if you want to analyze"
        " multiple cities."
    )
    node = IndexNode(text=wiki_summary, index_id=wiki_title, obj=agents[wiki_title])
    objects.append(node)

vector_index = VectorStoreIndex(objects=objects)
query_engine = vector_index.as_query_engine(similarity_top_k=1, verbose=True)
```

The `text` argument carries the description, `index_id` is the city name and `obj` is the agent taken from the dictionary.

*Router.* The top-level retriever is a `VectorStoreIndex` constructed with `objects=objects`, the list of nodes, and exposed as a query engine with `similarity_top_k=1` and `verbose=True`.

*Stated limit.* Every node's description restricts it to looking up specific facts about its own city and says not to use it for analyzing multiple cities.